Even when a JWT points to a properly labeled key, verification for Claude Platform OAuth (beta) can break because of a different signing key in the same JWKS (JSON Web Key Set). One unlabeled signing key renders every key in the set unusable. The assertion's header also has to name a key that the JWKS contains, and any `alg` declared by that key has to equal the signing algorithm. The label involved is the key ID, `kid`.